For ten days, a fitness app's leaderboard-recalculation agent has been frozen. It normally runs on a timer, and some of its sessions hold working files that the team still needs. Two things can happen once it is unpaused on a self-hosted Claude Managed Agents server. Its scheduled deployments begin starting sessions again, so any unwanted ones should be paused or archived beforehand. Also, idle time can keep counting during a pause, and a session beyond its idle limit can lose `/workspace` shortly after the unpause.

An administrator resets the idle time by sending each session an update with no changes, at `paused` and just before unpausing. In the Python SDK:

```python
client = Anthropic()

for session in client.beta.sessions.list(
    agent_id="agent_local_011CYm1BLqPXpQRk5khsSXrs", statuses=["idle"]
):
    print(session.id, client.beta.sessions.update(session.id).updated_at)
```